Most questions to a restaurant's back-office assistant concern tonight's bookings. A tool for reordering linens gets used about once a month, yet its definition occupies Claude's context in every request.

With the tool search tool in the Claude API (Claude 4.5 and later models), the developer can hold that tool back. One field, `"defer_loading": true`, goes next to `name`, `description` and `input_schema`:

```json
{
  "name": "order_linens",
  "description": "Reorder tablecloths and napkins",
  "input_schema": {
    "type": "object",
    "properties": { "item": { "type": "string" } },
    "required": ["item"]
  },
  "defer_loading": true
}
```

A tool marked this way enters the context only after Claude discovers it through search. A tool that lacks the field, such as the bookings lookup, loads immediately. The request also needs a search entry like `tool_search_tool_bm25_20251119`, left non-deferred, and the linen definition is still sent in `tools` each time.